Federation loses to other credentials in the environment: an Anthropic SDK client or the `ant` CLI prefers `ANTHROPIC_API_KEY` or `ANTHROPIC_AUTH_TOKEN` when either is set, so a federated Claude workload unsets both. It then needs four values for its `org:admin` rule. The rule ID, beginning `fdrl_`, goes in `ANTHROPIC_FEDERATION_RULE_ID`. The organization goes in `ANTHROPIC_ORGANIZATION_ID`. The target service account's ID, beginning `svac_`, goes in `ANTHROPIC_SERVICE_ACCOUNT_ID`. The identity token comes from either `ANTHROPIC_IDENTITY_TOKEN_FILE` or `ANTHROPIC_IDENTITY_TOKEN`.